A Claude Code plugin that worked yesterday can stop working for every user who updates, even though its author changed nothing. One cause is that another plugin it relies on shipped a release that renamed an MCP tool it calls. This happens when the author declared that dependency without a version constraint, because a plugin with no semantic-version range on a dependency takes whatever new release of it appears.